`image.tag` and `image.reference` are values of the server Helm chart for self-hosted Claude Managed Agents on Kubernetes. When your values set neither one, the chart deploys the image of its own release. That default matters when you only want to change a setting: running `helm upgrade` from a newer archive can upgrade your servers and your database, skipping the backup that the upgrade procedure calls for. Apply settings changes from the archive of the release that is already installed.